**For easier debugging, I want to put the user's email and a snippet of the prompt into `reference_id` on Inference hooks denials. Any problem?**

Don't. `reference_id` must stay opaque, with no request content and no personal data. It's your AI security server's own identifier for the evaluation:

```json
{
  "action": "deny",
  "reference_id": "scan_01HXPT4R9V"
}
```

In Inference hooks (Claude Enterprise organizations only), the value is a string or null of at most 50 characters drawn from `[A-Za-z0-9._:/-]`. Anthropic records it on the denial's `inference_hooks_request_denied` compliance activity and never shows it to the end user. An email address would also break the format, since `@` isn't in the allowed set. A malformed value is dropped silently, while the `action` is still honored.